# Review: a draft internal summary of ZDR for Claude Code

An administrator on Claude for Enterprise drafted five statements about Zero Data Retention (ZDR), the arrangement under which Anthropic does not store Claude Code prompts and responses except to comply with law or combat misuse. A reviewer corrected each one.

> "ZDR is on for our account, so new organizations get it too."

Incorrect. ZDR is set per organization. The Anthropic account team has to enable it separately for every new organization, including those under the same account.

> "There is no way to control which organization developers log in to."

There is. Deploying the `forceLoginMethod` and `forceLoginOrgUUID` managed settings requires that claude.ai logins in Claude Code belong to the ZDR organization.

> "Nothing about our users or tools is retained anywhere."

Too broad. Account emails, seat assignments, and similar administrative data are retained under standard policies. Data handled by MCP servers, third-party tools, and other external integrations is outside ZDR, so those services must be reviewed on their own.

> "Claude in Chrome is covered by ZDR."

It is not covered, and Claude Code with ZDR cannot use it. Members may use the extension outside Claude Code where the organization permits.

> "A Business Associate Agreement (BAA) covers Claude Code only with ZDR."

That is true only for organizations without the HIPAA configuration. An organization that has enabled HIPAA can bring local sessions in the Claude Code CLI and Claude Desktop's Code tab under its BAA without ZDR, once the unified configuration or the earlier (local mode) one is applied.